Removing an exchange rate, a calculated item or a check from finance data through Claude matches the tool names `delete_exchange_rate`, `delete_calculated_item` and `delete_check`. Two further pairs sit beside them: `delete_dimension` with `delete_dimension_value`, and `delete_mapping` with `delete_mapping_rules`. These seven names appear on the Claude Marketplace page for Aleph, a plugin for financial planning and analysis (FP&A) data that works in Claude and Claude for Excel.